Why a Safety Case closed is something its file can tell you in Enterprise Frontier Safeguards (beta). Anthropic may have your response to the investigation request (`responded`), the 7 calendar days from `created_at` may have passed with no valid response (`window_ended`), or Anthropic may have ended the case early (`ended_by_anthropic`). More values can be added. Look in `status.reason.type` once `status.type` is `closed`. An `open` file has no `status.reason`, and a closed file with no stated reason sets it to `null`.